### Why local validation can't catch every web tool rejection

*I mirrored all the hostname rules in a pre-deploy check for my Claude Managed Agents configs. If the check passes, can agent create still fail on `web_search` or `web_fetch` settings?*

It can, because some rejections depend on the provider and not on syntax. They happen at the same points as the format checks: agent create or update, and session create or update that supplies `tools`. There are three:

1. A listed domain is one that Anthropic's crawler may not access.
2. The `timezone` in `user_location` (the `web_search` setting that localizes results by approximate place) is not a valid IANA zone. `America/Los_Angeles` is a valid example.
3. The `country` in `user_location` is unsupported, and the message ends `not a country the search provider supports`.

Keep error handling around those calls even after your check passes.